An account executive learns that a former champion has joined another firm. His instinct is to email her right away, but a colleague may already be working a deal there.

The Common Room plugin's contact-research skill draws a line for this case. After a former champion changes jobs, Claude checks the new company. If that company is a customer or has an open opportunity, the skill tells Claude to inform the company's owner instead of offering outreach. When neither is true, and the move is worth acting on, Claude offers one of two other skills in the same plugin: compose-outreach for outreach, or contact-actions for enrollment. In the executive's case, an open opportunity at her new employer means the owner hears about the move and no outreach is offered.